**I tested my connector in the Claude mobile app and never got asked how I wanted to sign in. Is phone support broken?**

Nothing is broken. The **How do you want to sign in?** dialog box, which offers **Continue with Claude** for connectors that support it, doesn't appear in the Claude mobile apps on any plan. People there connect through your login page as usual.

Claude shows the dialog box on claude.ai and in Claude Desktop. The claude.ai case includes a phone's browser, so you can see the dialog box on a phone by opening claude.ai there instead of the app. The plan matters too: on Enterprise, for example, it appears only on your connector's test page. Sign-in with Claude for connectors is in beta and is for remote connectors with a Verified directory listing.